**Counting every file Claude handed over: is `generated_files` enough?**

*I've used the Compliance API for a while and tally Claude's file output from `generated_files` alone. A user says a file is missing from my count.*

Check `files` on the assistant messages as well. Get chat messages, for Claude Enterprise organizations, can list a file from Claude in either of two arrays:

- `generated_files` holds files that the assistant created during the conversation through tool use, such as PDFs, spreadsheets or slide decks.
- `files` normally holds user attachments, but on an assistant message it can also include files that Claude gave the user from a session in the cloud.

For messages whose `role` is `assistant`, read both arrays, allow either one to be `null`, and record which array listed each entry, since that decides the content endpoint for the download.